**Q: I'm a bit nervous about an assistant rewriting my config. With the product-legal customize skill in claude-for-legal, I get to confirm before anything is saved, correct?**

Correct, according to the skill's instructions. When you change your product counsel profile through `/product-legal:customize` in Anthropic's claude-for-legal repository, the skill tells Claude to work in this order: show the current value, ask for the new value, explain what changes downstream, confirm, and then write it to the config. Writing is the last step, after you have seen the old setting and heard how the change affects later output. A separate guardrail reads "One change at a time," which tells Claude not to re-ask the whole setup interview.